Before switching to Claude Sonnet 5.6, a quick way to learn whether existing server names still work is to send that model a request listing those servers. A 400 error, which states the limits, means a name is empty, over the length limit, or uses a character that isn't supported; `localhost:8080` fails on its colon. No test is needed for short ASCII names made of letters, digits, underscores and hyphens, such as `example-mcp`. These checks apply to servers used through the MCP connector.